A genealogy app looks up obscure surnames and village names online. Its developer treats any lookup that brings back nothing as an outage, so the on-call phone rings whenever a user asks about a little-known ancestor.

The web search tool on the Claude Messages API separates these two outcomes. A search that runs properly and matches nothing is a success: the `web_search_tool_result` block comes back with an empty list as its `content`.

```json
{
  "type": "web_search_tool_result",
  "tool_use_id": "srvtoolu_a93jad",
  "content": []
}
```

A real failure looks different. Its `content` is a single object of type `web_search_tool_result_error` that carries an `error_code`. The app should raise alerts only for that object, and treat the empty list as "no matches found", perhaps inviting the user to try another spelling.